Marco is building a desktop client and is writing the handler for messages that tell it a server's tools have changed. His first draft searches the top level of `params` for something that says which listening stream the message belongs to, and finds nothing.

In the Model Context Protocol (MCP), specification version 2026-07-28, that identifier sits one level deeper. A `notifications/tools/list_changed` notification, which a server SHOULD send when its available tools change, holds the subscription's ID inside `params._meta`, keyed as `io.modelcontextprotocol/subscriptionId`:

```json
{
  "jsonrpc": "2.0",
  "method": "notifications/tools/list_changed",
  "params": {
    "_meta": {
      "io.modelcontextprotocol/subscriptionId": "listen-1"
    }
  }
}
```

Here the subscription is `listen-1`. Marco changes his handler to read that key from `_meta`. These notifications go to clients that opened a `subscriptions/listen` stream with `toolsListChanged: true`.